**Found an unlabeled Claude API key in an old environment file. Short of asking around, can I learn which organization it belongs to?**

If the key still works, make a request with it and read the `anthropic-organization-id` response header. Anthropic added that header to all Claude API responses on February 10, 2025, and it provides the organization ID associated with the API key used in the request.

It is a response header, so you look for it in what the API sends back and don't set it on your request. The value is an organization ID, which you can compare with the IDs returned for keys whose owners you already know.